Two ceramicists, Jules and Amina, are about to set up a business together in Nantes. They have settled on a name they both like, and they worry that another firm may already be using it.

They can find out ahead of time with Contract-Factory — Sociétés & SIREN, a plugin listed on the Claude marketplace. One of its functions is to check whether a company name is already taken before the user incorporates a company in France. The plugin's data comes from the National Business Register (Registre National des Entreprises, RNE), and its tool list includes `check_name_availability`. According to the listing, access is free and needs neither a sign-up nor an account, so the pair can add the plugin to Claude and check their chosen name before they register the company.